**Ways to configure the Claude Platform on AWS provider**

The Claude Platform on AWS provider for Claude Desktop on 3P (version 19.9903.0 or later) can be configured in four places: in the app, with MDM (mobile device management), with a bootstrap server, or in the Enterprise Admin Console. The in-app route also serves other devices. Reopen the in-app configuration window (**Developer > Configure Third-Party Inference…**), click **Export**, and deploy the resulting file with MDM. If **Credential kind** is **Static API key**, that file contains the key in plain text.